A Claude API response with HTTP status 200 and `stop_reason: "server_timeout"` comes from a request that hit the server's time limit. That response takes the place of a `timeout_error`. The feature behind it is Resumable Messages, which is in beta and has to be enabled; it is meant for requests that could run up to that limit.